Git over SSH may work in your own terminal and still fail when Claude Code runs it with Bash sandboxing turned on. If your setup depends on an agent to supply the key, switch to a key file. Keep in mind that v2.1.341 and later hide most of `~/.ssh`, so the file must be listed in `sandbox.filesystem.allowRead`, which exposes it to all sandboxed commands. The key file is needed because the sandbox, by default, blocks the socket of the SSH agent.